**Managing customers and products in Anrok from Claude**

Adding a customer and mapping a new product to the right tax category are two of the actions that Claude can take on Anrok tax data. Eight tools relate to these records. For customers, Claude can call `create_customer`, `get_customer` and `list_customers`. For products, the choices are `create_product`, `get_product`, `list_products`, `list_product_id_mappings` and `list_product_tax_categories`. These tools come from the Anrok plugin in the Claude marketplace.